**Q: Nineteen tasks in the single-agent-loop-kit support-desk eval means nineteen model calls, so it's a tiny run. Have I got that right?**

That undercounts it by a wide margin. The support-desk runbook in anthropics/single-agent-loop-kit puts one pass over the nineteen tasks at around a hundred model calls, and live runs spend real tokens. The runbook's baseline command also uses `--reps 2`.

The tasks are not equal in cost, either. The expensive ones are the three diagnostics tasks that reach the device log, because that log is 900 lines long. The runbook has you probe one light task (`t08`) and one heavy task (`t09`) first, and estimate the baseline's tokens from those two calls.